Earlier copies of a turn-scoped reminder should stay exactly where they are in `messages`. A turn-scoped reminder is a `role: "system"` message with `clear_at: "next_user_message"`, offered in beta by the Claude Messages API under the `mid-conversation-system-clear-at-2026-08-21` header. During a tool loop, only the copies positioned after the last user message are visible to the model, so repeated appending does not cause the reminder to accumulate.